Before launch, a language school wants to log which grammar notes its tutor bot leans on most, and the developer has to design the table columns.

The shape is fixed when the notes are sent as `search_result` blocks with citations enabled on the Claude Messages API. Each resulting citation has `type` set to `"search_result_location"` and six further fields:

```json
{
  "type": "search_result_location",
  "cited_text": "Use the preterite for completed actions.",
  "source": "kb://spanish-past-tenses",
  "title": "Spanish Past Tenses",
  "search_result_index": 0,
  "start_block_index": 0,
  "end_block_index": 1
}
```

The `source` and `title` values identify the note, and `cited_text` holds the cited passage. The integer `search_result_index` says which search result in the request was cited, while `start_block_index` and `end_block_index` mark a slice of that result's `content` array. The title column should be nullable, since `title` is a string or null. Managed Agents `agent.message` events don't include citations.